**Q: Our scheduled Claude Security scan started failing after our merge queue merged an edit to the cron line. I suspect GitHub now runs it as the merge queue app. Could that be it?**

That fits the behavior that the Claude Security plugin's CI guide describes. GitHub usually runs a scheduled workflow as whoever last changed its `cron` line. When that is an app, such as a merge queue, the scheduled scan job fails unless the action's `allowed_bots` input names the app. The sample scheduled workflow shows the input commented out, with the merge queue as its value. Uncomment it under the action's `with:` block:

```yaml
          allowed_bots: github-merge-queue[bot]
```